The `assertion` in a Workload Identity Federation token exchange on Claude Platform is the JWT issued by an identity provider, and its signature must use an asymmetric algorithm from the RSA or ECDSA families: ES256, ES384, ES512, RS256, RS384, RS512, PS256, PS384 or PS512. Anthropic rejects HMAC (`HS256`, `HS384`, `HS512`) and `none`. The JWT header also needs a `kid` (key ID) matching a key in the issuer's JSON Web Key Set (JWKS), and a token without `kid` is rejected.